Bundle targets, the records of a Bundle attached to a Slack channel or workspace, are a poor guide to a `400` `bundle_attachment_not_supported` from the Claude Tag API (beta, Claude Enterprise organizations only). Most unsupported attachments have no target, so the list might not show the cause. The API can change Bundles attached to channels, group direct messages, workspaces, or Slack defaults (Claude Tag's Slack page in claude.ai). Channel rules, which apply a Bundle to channels by name, don't prevent changes either.